The beta Create a Message Batch endpoint of the Claude API, `POST /v1/messages/batches`, accepts four headers, and each of them is marked optional. `anthropic-version` is a string, `anthropic-beta` is an array of `AnthropicBeta` values, `anthropic-user-profile-id` is a string, and `anthropic-workspace-id` is a string. They accompany the request body that holds the batch of Message creation requests.